**An "Ask the Company" agent in Claude Cowork: what it is and what it connects to**

Claude Academy's use case "Build an 'Ask the Company' agent" is an engineering project in Claude Cowork. The result is an internal agent that takes an engineer's question in plain English, looks for the answer across the company's wiki, code and data warehouse, and replies with a citation showing where the answer came from.

The agent reaches those systems through connectors. A connector links Claude to one of your tools so that it can work with that system directly. In Cowork you add one for each tool you want Claude to use, and you control the permissions and access that Claude has.

Three tools make up the suggested setup, and each covers a different kind of knowledge.

*Confluence* holds what has already been written down. Claude searches the wiki and runbooks there first, looking for the documented answer. Access to Confluence comes through the Atlassian connector, which covers both Jira and Confluence.

*GitHub* holds the code and its ownership records. With the GitHub connector, Claude reads code, READMEs and CODEOWNERS files, which lets it answer "how does X work" and "who owns X."

*Snowflake* holds the numbers. Its connector lets Claude query the warehouse for questions of the form "how many" and "why did the metric move." Of the three connectors, Snowflake is the one marked optional.